`connection_auth_target` belongs to a group of three authorization request parameters that signing in with Claude (beta) doesn't use. The other two are `connection_type` and `user_profile_id`, and a sign-in request should leave all three out. `request_uri` follows a different rule, because it is conditional. An app includes it only after making a pushed authorization request (PAR), and its value is the one that the PAR endpoint returned.